**Q:** Users behind our web proxy hit `Login Error: Hostname/IP does not match certificate's altnames` when signing in to Claude Code on Claude for Government. Do we need a new gateway certificate?

**A:** Look at the Claude Code version first. The likely cause is a proxy address that starts with `https://` combined with a Claude Code release older than 2.1.307. Check the version in a terminal:

```bash
claude --version
```

Update Claude Code, then have the user sign in again. The Claude for Government setup requires Claude Code 2.1.336 or later, so update to at least that. The managed settings turn off background updates, so distribute the version through your deployment tooling, or have users run `claude update` (standard installer) or their package manager. Claude Code is in early access in Claude for Government.